**Managing polls and surveys for a Zoom webinar**

A new webinar poll is created with a POST to `/webinars/{webinarId}/polls` (`webinarPollCreate`), and a GET on that path lists existing polls (`webinarPolls`). One poll, at `/webinars/{webinarId}/polls/{pollId}`, is fetched with GET, deleted with DELETE and changed with PUT, the last being `webinarPollUpdate`. The webinar survey at `/webinars/{webinarId}/survey` also accepts GET and DELETE, but its update goes through PATCH as `webinarSurveyUpdate`. This is how the Zoom Meetings API appears in the reference file of the partner-built Zoom plugin in Anthropic's knowledge-work-plugins repository.